After moving his main model from Opus 4.8 to Opus 5, Diego, who maintains a logistics backend, noticed that Sonnet 5.5 had stopped reviewing his debugging sessions.

In Claude Code that reviewer is the advisor, a deprecated tool through which Claude consults a second model. The advisor has to rank at or above the main model, and the accepted list narrows as the main model rises:

- **Opus 4.7 or Opus 4.8:** Fable, Opus 4.7 or later, or Sonnet 5.5 or later.
- **Sonnet 5.5:** Fable, Opus 5 or later, or Sonnet 5.5 or later.
- **Sonnet 5.6:** Fable, Opus 5 or later, or Sonnet 5.6.
- **Opus 5 or later:** only Fable or Opus 5 or later.

Sonnet 5.5 was valid for Opus 4.8 (on Claude Code v2.1.287 or later) but isn't for Opus 5. He can switch to an accepted model:

```
/advisor claude-opus-5-5
```

Fable would also work, given Fable access.